**Claude Fable 5.1 misses small details in dense charts. How do I fix that?**

*I send one crowded chart with a question and get an answer that overlooks the fine points. I figured a single look at the image was all a model could do.*

It can do more if you give it tools to crop and zoom. On complex visual inputs such as dense charts, Claude Fable 5.1 performs best when it works iteratively: analyzing the image, cropping into a part of it, and visually verifying what it sees. So when answers about charts or dense images lose detail, supply that ability. A container with the raw files and image libraries gives the full benefit, and a standalone cropping tool helps too.